**One rule for a whole family of shell commands**

Fatima's list of shell commands that Claude Code may run has grown to forty lines, many of them small variations on the same npm or git call. Each new variation means another prompt and another line.

Wildcard patterns shorten that list. Claude Code 2.1.0 (January 7, 2026) added wildcard pattern matching for Bash tool permissions, the rules that govern Claude's shell commands. The `*` could be placed at any position in a rule:

```text
Bash(npm *)
Bash(* install)
Bash(git * main)
```

The first example puts the wildcard at the end and covers commands that begin with `npm`. The second puts it at the start and covers commands that end in `install`. The third puts it in the middle, between `git` and `main`. Fatima replaces her many npm lines with `Bash(npm *)` and her commands on the main branch with `Bash(git * main)`.